**I'm new to this. If agent tokens from self-hosted Claude Managed Agents are signed, why does it matter who receives them?**

The signature shows that your server issued the token. It doesn't tie the token to whoever presents it. Anyone who holds an agent identity token can act as that agent at the token's audience until it expires, so send tokens only to MCP servers whose operator you trust.

Each audience's `urls` in the `agent_identity` settings are URL prefixes that limit where the server sends a token:

```yaml
agent_identity:
  direct:
    audiences:
      - audience: https://mcp-gateway.example.com
        urls:
          - https://mcp-gateway.example.com
```

This excerpt omits `issuer` and `key_file`. The receiving side has a matching duty: a gateway should never pass the token on, and it should call each tool with its own credential.